**No valid schema from a list declared inside a method**

A `List<Book>` declared as a local variable gives the Claude Java SDK nothing from which to derive a valid JSON schema for structured outputs, the feature that fits Claude's reply to a schema. Put the same type on a field, such as `public List<Book> books;` in a class named `BookList`, and derivation succeeds. The difference is scope: Java retains generic type information for fields as part of class metadata and loses it elsewhere. That loss is called generic type erasure.